**Two workflow patterns for skill authors**

Anthropic's anthropics/financial-services repository on GitHub includes a skill-creator skill inside its financial-analysis plugin. One of that skill's reference files, `references/workflows.md`, describes two workflow patterns for writing skills: sequential workflows and conditional workflows. Each one answers a different kind of task.

The sequential pattern is meant for complex tasks. The reference advises breaking the operations into clear, sequential steps, and it adds that it is often helpful to give Claude an overview of the process towards the beginning of SKILL.md, the instruction file of the skill. Such an overview lists the steps in the order in which they are carried out, so that Claude sees the whole process near the top of the file.

The conditional pattern is meant for tasks with branching logic. Here the advice is to guide Claude through decision points: places where the next steps depend on the answer to a question, and where each answer leads to its own set of steps.

The difference between the two lies in the path through the task. A sequential workflow has one path, and every step follows the one before it. A conditional workflow forks, and the skill tells Claude which branch to follow once the deciding question has been answered.